**Starting from one service account, how can I see which workspaces it belongs to, and put it in or take it out of one? I'm using TypeScript.**

Use `client.organization.serviceAccounts.workspaces` in the Anthropic TypeScript SDK, which handles a service account's workspace memberships.

```ts
// GET /v1/organizations/service_accounts/{service_account_id}/workspaces
client.organization.serviceAccounts.workspaces.list(serviceAccountID, { ...params });

// POST /v1/organizations/service_accounts/{service_account_id}/workspaces
client.organization.serviceAccounts.workspaces.add(serviceAccountID, { ...params });

// DELETE /v1/organizations/service_accounts/{service_account_id}/workspaces/{workspace_id}
client.organization.serviceAccounts.workspaces.remove(workspaceID, { ...params });
```

Watch the first argument: `list` and `add` take the service account ID, but `remove` takes the workspace ID. From `list` you get a `ServiceAccountWorkspaceMembersPageCursor`, from `add` a `ServiceAccountWorkspaceMember`, and from `remove` a `WorkspaceRemoveResponse`.